The text editor tool is a tool built into Claude, used through the Claude API, that lets Claude work with files and directories much as a person would in a standard text editor. "Built in" has a narrow meaning here: only the tool's schema, the description of the operations Claude can request, comes with Claude. The implementation, meaning the code that actually carries out those operations on files, is not included. A developer who wants Claude to use the text editor tool must write that code.